`/loop` is a Claude Code command that repeats a prompt on an interval inside a session that is already open. The interval comes first, followed by the prompt:

```text
/loop 15m check CI on this branch, and if it's red pull the failing job's log, fix it and push
```

Here Claude checks the branch's CI every 15 minutes and fixes and pushes when a job is failing. Every repetition is added to that same session as another turn, so avoid leaving a loop running in a conversation that is already long.